When a Claude API call that picks its inference location comes back with status 400, two checks cover the location-related causes. Look at the model first, since anything older than Claude 4.6 rejects the parameter. Then look at the workspace, which refuses a geo absent from its `allowed_inference_geos` restriction list. In both cases the request field that triggers the error is `inference_geo`.